A manager at a landscaping franchise assumes that installing the latest version of the quote-writing agent's server will clean up any credentials that slipped out earlier. The developer has to correct that plan.

Upgrading self-hosted Claude Managed Agents leaves exposed secrets working. A secret that an earlier release exposed stays valid until someone replaces it. Three cases can be fixed before the upgrade:

1. **An environment key passed to `cma-server-admin` where an ID belonged.** It might be in the server log, so search for `sk-ant-oat01-...` and replace each key found.
2. **The server API key in an environment variable of your own worker.** Agents can read it. Remove it, replace it, and replace the environment keys.
3. **Your own workers using the `srt` sandboxing script.** Sandbox code could read the environment key. Redo the script and policy setup, then replace the key.